**New to this. What does a complete Valibot example look like for getting typed JSON back from Claude in TypeScript?**

With the Anthropic TypeScript SDK, wrap your Valibot schema in `toStandardJsonSchema` from `@valibot/to-json-schema`, then hand it to `betaStandardSchemaOutputFormat`. Standard Schema support is in beta, so the request goes through `client.beta.messages.parse()`:

```ts
import { betaStandardSchemaOutputFormat } from '@anthropic-ai/sdk/helpers/beta/standard-schema';
import Anthropic from '@anthropic-ai/sdk';
import * as v from 'valibot';
import { toStandardJsonSchema } from '@valibot/to-json-schema';

const client = new Anthropic();

const NumbersResponse = toStandardJsonSchema(
  v.object({
    primes: v.array(v.number()),
  }),
);

const message = await client.beta.messages.parse({
  model: 'claude-sonnet-5-6',
  max_tokens: 1024,
  messages: [{ role: 'user', content: 'What are the first 3 prime numbers?' }],
  output_config: {
    format: betaStandardSchemaOutputFormat(NumbersResponse),
  },
});

console.log(message.parsed_output?.primes); // [2, 3, 5]
```

The format belongs under `output_config.format`, and the validated object comes back on `message.parsed_output`.